A break count of zero means success in a Claude API preserved-thinking measurement under one condition: the test slice, the captured conversations being replayed, sends thinking blocks back on most turns. A break is an edit to earlier history that invalidates later thinking blocks on a model with preserved thinking, such as Claude Fable 5.2. If the slice replays thinking rarely or never, the same zero marks a broken measurement.